**Q: How do I remove a file through the beta Files API of the Claude API?**

Use the Delete File operation, which is a `DELETE` request to `/v1/files/{file_id}`. Replace `{file_id}` with the ID of the file to be deleted:

```
DELETE /v1/files/{file_id}
```

This path is shared with another operation of the beta Files API. A `GET` request to `/v1/files/{file_id}` retrieves the file's metadata, and a `DELETE` request to the same path deletes the file, so the HTTP method decides which of the two happens. Of the five operations in the beta Files API, Delete File is the only one that uses the `DELETE` method.